Comparing webhook support across platforms turns up no difference in API, status or model coverage. One shared entry describes it: the Managed Agents API, in beta, for all models. These terms hold on the Claude API, and a developer using Claude Managed Agents webhooks finds them unchanged on Claude Platform on AWS.